**A short readiness checklist for trying Skills**

Have you made API requests before, at least at a basic level? Do you have either a Claude client SDK or the pair `curl` and `jq`? Can you sign in to the Claude Console at platform.claude.com, or are you ready to sign up there? Three yes answers cover the tooling, experience and account requirements of the Agent Skills quickstart for the Claude API, where Skills give Claude expertise for creating documents.